**`--max-turns` in the Claude Code GitHub Action**

`--max-turns` is a Claude Code CLI argument that limits the number of conversation turns. In the Claude Code GitHub Action, you pass it through the `claude_args` input of the `anthropics/claude-code-action` step, followed by the number of turns to allow. Each workflow run consumes both GitHub Actions minutes and tokens, so this limit is one of the ways to cap how much work a run can do.

```yaml
claude_args: "--max-turns 5"
```